**Why a remote session transcript can contain an empty text block**

An empty `text` block marked `added_as_context: true` in a remote session transcript signals withheld content. Claude's apps add certain notes for the assistant to a user's message that the user never sees, and Anthropic's Compliance API withholds some of these, while returning other added text completely. The transcript also omits images and thinking blocks, keeping user prompts, assistant responses, and tool calls with their results. Remote sessions are Cowork sessions in Anthropic-managed cloud environments, and the endpoint is Retrieve remote session messages:

```
GET /v1/compliance/apps/sessions/remote/{claude_remote_session_id}/messages
```